While porting a real-estate listing writer to Claude Models on Google Cloud (Anthropic managed), a developer opens the Claude Console to generate a secret for the new setup and cannot create one. His deployment config still exports the variables from his earlier Claude API integration.

This offering, the Anthropic-run Claude API reached through a Google Cloud project, doesn't use API keys. Setup creates a new Anthropic organization, and API keys can't be created in the Claude Console for that organization. Requests carry a Google OAuth 2.0 access token, which the SDK client obtains from Application Default Credentials.

The SDK client for this offering (`AnthropicGoogleCloud` in Python) ignores three environment variables:

* `ANTHROPIC_API_KEY`
* `ANTHROPIC_AUTH_TOKEN`
* `ANTHROPIC_BASE_URL`

His old values therefore have no effect on that client. For local work, he runs `gcloud auth application-default login`. A custom base URL belongs in `ANTHROPIC_GOOGLE_CLOUD_BASE_URL`.